**True or false: five statements about Claude Opus 5.6**

**1. Sampling parameters are always safe to carry over to Claude Opus 5.6.**
False. Sampling parameters, the request settings that influence how output tokens are selected, are among the settings that can make Claude Opus 5.6 (`claude-opus-5-6`) return a 400 error.

**2. The place to look up settings that can cause that error is the launch post.**
False. The "Request requirements" section of the Claude Opus 5.6 migration guide covers them: https://platform.claude.com/docs/en/models/opus-5-6/migration-guide#request-requirements. A developer whose request fails after a model switch should compare its settings with that section.

**3. The launch post is hosted on anthropic.com.**
True. The announcement of Claude Opus 5.6, which was released on December 21, 2026, is at https://www.anthropic.com/claude-opus-5-6-and-sonnet-5-6.

**4. Anthropic publishes a document on the model's safety evaluations.**
True. It is called the system card, and for Claude Opus 5.6 it covers both safety evaluations and deployment decisions. The address is https://www.anthropic.com/document/claude-opus-5-6-sonnet-5-6-system-card.

**5. Request settings such as sampling parameters are the only source of 400 errors on this model.**
False. Data retention is another. Claude Opus 5.6 requires 30-day data retention unless an organization is eligible to use it with zero data retention, and on the Claude API a request that falls short of the requirement returns a 400. Organizations that use zero data retention or a cloud platform should check the model-specific data retention requirements first.